**Q: Someone offered to sponsor me as a Maintainer in the MCP project. Before I say yes, what would I be on the hook for besides merging pull requests?**

A Model Context Protocol Maintainer owns the operational health of their area: stable tests, current documentation, the release process and milestone planning. You would review escalated decisions within the project's escalation timelines, and see that any proposal going up to Core Maintainers is refined and considers its impact across the ecosystem. Growing people is part of the job, through mentoring Members and sponsoring future Maintainers. You would also speak for your area's users, represent MCP externally when asked, join roadmap and governance discussions, and participate in the project's GitHub and Discord channels.